An engineer at an airline is matching certificates for the Claude Enterprise MCP tunnel behind a crew-scheduling assistant. The tunnel's page lists more certificate authorities (CAs) than he has fingerprints for. He collected fingerprints only from the deployment that serves traffic today.

The audit that follows revoking a setup token has to cover each install of the tunnel. That includes stopped installs and any that share a cluster or host with another one. On Helm, he prints each CA fingerprint using that install's own name and cluster context. On Docker Compose, he uses that install's own deployment directory. An added host uses its first host's CA, so those two share a fingerprint.

With the full set, he asks the Owner to compare it against **Certificates** on the tunnel's page. The comparison matters because revoking a token leaves any CA that it added in place.